**`mcp_server.name` and `mcp_tool.name` in Claude Code cost metrics**

`mcp_server.name` and `mcp_tool.name` are attributes of Claude Code's OpenTelemetry metric `claude_code.cost.usage`. They identify the MCP (Model Context Protocol) server and tool whose result the request consumed, and both are absent when the request consumed no MCP tool result. Built-in, claude.ai-proxied, and official-registry names appear verbatim. User-configured names can be replaced with `"custom"`, and `OTEL_LOG_TOOL_DETAILS=1` restores the real names.